**`defer_loading`: what counts as changing `tools`**

`defer_loading: true` on a Claude API tool keeps that tool out of Claude's context and out of the prefix check, the test that decides whether preserved thinking is still valid. This lasts until a message or a tool search result refers to the tool. Before that point, adding, updating, or removing it isn't a change. After it, each of those is one. Toggling `defer_loading` in either direction changes `tools` as well. A request needs at least one tool that isn't deferred, or it can get a 400 error naming `defer_loading`.